`addTextContent` is the builder method that sets the text of a user message for Claude Managed Agents in the Java SDK (beta). It is called on `BetaManagedAgentsUserMessageEventParams.builder()` with the message as a string. The built object is an event, and it becomes part of a request only when it is passed to `addEvent(...)` on the `EventSendParams` builder.

```java
var message = BetaManagedAgentsUserMessageEventParams.builder()
    .addTextContent("Review the auth module")
    .build();

var params = EventSendParams.builder()
    .addEvent(message)
    .build();
```